Palo Alto Networks had onboarded 2,500 developers to Claude on Google Cloud when its Claude Platform case study was written, and it was ramping up to 3,500 in the coming months. The 3,500 figure also appears in the case study's headline statistics as "3,500 developers onboarded and ramping up," while the list of results gives 2,500 as the number already onboarded.